**Making a skill's output consistent: two patterns**

An author whose skill must turn out consistent, high-quality output can choose between two techniques that Anthropic documents: give the skill a format template, or give it paired inputs and outputs to follow. These are called the Template Pattern and the Examples Pattern. Both are written up in `output-patterns.md`, which belongs to the references of the skill-creator skill. That skill is part of the financial-analysis vertical plugin in the anthropics/financial-services repository on GitHub.